**Q: One hour, 7500, 86400. Three different lifetime numbers for Azure federation with Claude. Which is which?**

All three are values of `max_jwt_lifetime_seconds` on an Anthropic federation issuer, the record that represents your Microsoft Entra tenant in Workload Identity Federation. The setting caps the lifetime of the incoming Entra tokens that the issuer accepts.

| Value | Where it comes from |
| --- | --- |
| 1 hour | The issuer default |
| `7500` | Set by the **Microsoft Entra** tile in the Claude Console's **Connect workload** wizard |
| `86400` | Required for managed identity workloads |

Azure issues managed identity tokens with up to 24 hours between `iat` and `exp`, so an issuer at either smaller value has to be raised to `86400`. That has a cost: a leaked Entra token remains exchangeable for longer.